**Sandboxes and servers are stopped on our Kubernetes cluster. How do I dump and encrypt the self-hosted Claude Managed Agents database before moving to the new release?**

Pipe `pg_dump` into the `age` encryption tool, with your public key file `cma-backup.agepub` in the current directory:

```bash
set -o pipefail
PGSSLMODE=require pg_dump -d '<connection-string>' -Fc \
  | age -r "$(cat cma-backup.agepub)" -o cma_server-<old-version>.dump.age
```

Substitute the old release's number for `<old-version>`, and make sure that file name is unused, since `age` overwrites files. The connection string goes in without a password; you're prompted for it. Your `pg_dump` must match the database server's major version (16 or later), or a restore can fail. Any error means the backup isn't usable and has to be redone.